Leaving effort unset means the Claude API falls back to a default level, which isn't the same for every model. A Swift app built on the beta Claude for Foundation Models package can instead hold effort constant across all of its requests, even when per-request reasoning hints from Apple's Foundation Models framework ask for something else. The setting that does this is `fixedEffort:`, passed when the model object is created, and it wins over those hints. This line fixes `xhigh` for the `.opus5_5` model, with `auth` as the credential:

```swift
ClaudeLanguageModel(name: .opus5_5, auth: auth, fixedEffort: .xhigh)
```